Read-only mode in Claude Tag blocks people, not programs. After an organization owner turns it on, people can't turn Claude on by hand in Slack channels, while requests to the Claude Tag API (beta, Claude Enterprise organizations only) still go through. The mode is useful in two setups: limiting Claude to approved channels, and syncing settings from version control, where it stops most manual changes between runs of the sync.